**What the `anthropic_telemetry_destination` data source returns and what it withholds**

Reading an OpenTelemetry destination through Anthropic's Terraform provider returns most of its configuration, but some information never comes back. The two groups compare as follows.

**Returned.** The data source exposes ten read-only attributes. Identity and naming come from `id` and `display_name`, the latter null when no name was set. Timing comes from `created_at` and `updated_at`. Configuration appears in `endpoint_url`, `header_names`, `traces` (the destination's settings for the traces it receives) and `workspaces` (which of the organization's workspaces it covers). Operational status appears in `state` and `delivery_health`.

**Withheld.** Two attributes return less than the full underlying detail.

| Attribute | What it gives | What it never gives |
|---|---|---|
| `header_names` | The names of the registered request headers | Header values, which are write-only |
| `delivery_health.traces.last_error` | A message describing the most recent failed delivery | The endpoint's response body, a header value, a network address or TLS details |

Header values are therefore absent in both places. They cannot be read from the list of registered headers, and they do not appear in a failure message either. A configuration that reads the data source can confirm that a header of a given name is registered, but it cannot check the value that was stored for it.

Because `last_error` omits response bodies, addresses and TLS specifics, a message such as `TLS failure` names the kind of failure without its particulars. The OpenTelemetry export guide explains the likely cause of each error.